A strategy consultant moves between clients in banking, online retail and factories. For each peer comparison he asks whether sector-specific measures should sit beside revenue and margins.

The comps-analysis skill in Anthropic's financial-services GitHub repository lists optional industry-specific additions for comparable company analyses ("comps"). They should be added only if critical to the analysis, because most comps work fine with just core metrics.

For Software/SaaS, the skill lists ARR (annual recurring revenue), Net Dollar Retention and Rule of 40. For Financial Services, it lists ROE (return on equity), Net Interest Margin and Efficiency Ratio. E-commerce has GMV (gross merchandise value), Take Rate and Active Buyers. Healthcare has R&D/Revenue, Pipeline Value and Patent Timeline. Manufacturing has Asset Turnover, Inventory Turns and Backlog.

For his factory client, the consultant would add Backlog only if it is critical to the question at hand, and would otherwise keep the core set.